**Can I keep marking customers with a list version Anthropic has retired?**

*We matched a batch of companies against an earlier ZDR eligibility list file and are only now getting around to updating their Claude API user profiles.*

No. A request that marks an end customer as eligible for zero data retention (ZDR) with a retired version's ID returns a `400` error. Match the end customer again, this time against the newest version of the list, then send that version's ID:

```python
client = anthropic.Anthropic()

profile = client.beta.user_profiles.update(
    "uprof_011CZkZCu8hGbp5mYRQgUmz9",
    policy_attestations={
        "efs_edc_20261119": {
            "type": "list",
            "eligibility_list_id": "elst_011CZkZEw1jJdr7oATSiWoB2",
        },
    },
    betas=["platform-efs-attestation-2026-11-05"],
)
```

This uses the Python SDK's beta method, and both IDs should be replaced with yours. Marks you made before the retirement are unaffected.